**History edits refused on Claude Opus 5.5 and Claude Fable 5.2**

Suppose a Messages API integration offers the model a new tool, rephrases its system prompt, or drops a block of text that the user sent several turns ago. On November 9, 2026, Anthropic tried each of those edits on an uncompacted conversation through the Claude API, and Claude Opus 5.5 and Claude Fable 5.2 requests returned a 400 error every time. Only one conversation of each kind per model was run. Those requests used adaptive thinking and had `prefix_mismatch_behavior` set to `"error"`.